**An old backslash workaround on Windows**

Months ago, Ingrid wrote a small script for Claude Code on Windows that doubled every backslash in a shell command just before it ran. After an update, most commands that passed through her script were refused.

Her script was a `PreToolUse` hook, and Claude Code 2.1.341 (December 9, 2026) changed Bash on Windows to refuse most commands whose backslashes such a hook had doubled.

The fix is to remove the hook, for two reasons. It hasn't been needed since version 2.1.340, and it can make `rm` delete the wrong files. The refusal covers most affected commands rather than all of them, so leaving the hook in place still carries that risk. Ingrid deletes the hook instead of adjusting it.